**Structured outputs, CMEK, and Claude Fable 5.2**

*Our organization has customer-managed encryption keys turned on. I was planning to get schema-shaped JSON from Claude Fable 5.2. Will strict tools work even if JSON output doesn't?*

No, both are unavailable to you. In an organization that uses customer-managed encryption keys (CMEK), neither Claude Fable 5.2 nor Claude Mythos 5.2 offers structured outputs. That term includes two features: strict tool use, set with `strict: true`, and JSON outputs, set with `output_config.format`. Claude Fable 5.1 has the same limitation under CMEK.

Strip `strict: true` and `output_config.format` from any requests your CMEK organization sends to these models. Then check the returned output with validation in your own code.